**Q: I'd like my srt-proxy decider to look at the payload before it rules. Can it ask for a small piece first and come back for more?**

It can ask, but only once. In Anthropic Sandbox Runtime's `srt-proxy`, a request gets one `need_body` verdict, and a second breaks the protocol. The decider names a `max` between 1 byte and 32 MiB, and the proxy replies with a `body` frame holding up to that many bytes as base64 `data`:

```json
{"t":"verdict","id":7,"action":"need_body","max":1048576}
{ "t": "body", "id": 7, "data": "<base64>", "cut": true }
```

`cut` is present when the body was longer than `max`. The decider then answers with an allow or a deny. While the proxy is still reading the body, the decider may end the request with a deny and do nothing else.